"How many days should I budget?" asks the developer of a seed-catalog generator. The company reaches Claude through Claude Models on Google Cloud (Anthropic managed) and wants the agent's typesetting commands to run on machines it controls.

That platform supports self-hosted sandboxes for Claude Managed Agents in beta for all models, with the `managed-agents-2026-04-01` header. The estimate has to include one condition: you write the worker yourself instead of running a prebuilt one. A worker is the process that claims queued sessions and executes tool calls.

The custom worker calls the Environments Work endpoints directly and authenticates with Google Cloud credentials, since Claude Console environment keys don't work there. Grant its identity `roles/claude.user` on the project. Give it a unique ID, sent in the `Anthropic-Worker-ID` header on every poll for work, and keep its credentials out of reach of tool calls.